**Briefing: how Cyera's employees reacted to Claude**

*Context.* Cyera, an AI security company with 1,500 employees, gave everyone access to Claude, with staff outside R&D using Claude Cowork. Joe Tustin (Principal Technologist for Applied AI) and Steve Klementowski (VP of AI) described the response in an interview on claude.com.

*Initial reaction.* Tustin said reactions covered "the whole spectrum." People who already used Claude or some other AI produced a huge spike in users as soon as Cyera enabled it. A second group saw a new tool and did not trust it.

*Response.* Cyera hosted 18 hours of livestreaming. Employees could come in whenever they liked, and the hosts sat and worked through problems with them. Tustin said people worked with Claude live until they reached an "aha moment," for example realizing that they were now prepped for a big upcoming call.

*What changed for users.* According to Tustin, employees are discovering that some tasks had always belonged to their job and that they had simply never had time for them. He thinks people enjoy it a lot more once they reach the point of creating things because they are having fun.

*Remaining difficulty.* Klementowski pointed to the gap in skill across the company. The first section of Tustin's full-day session included many reps who had never been in an agentic AI tool, while Cyera also employs AI engineers who, he said, "know ten times more than I can ever hope to know." Letting AI-fluent employees run while bringing others along was, in his view, one of the biggest challenges Cyera would continue to face in the next few months.